**Q: The CDK-generated Bedrock policy in the riv2025 agent demo covers `anthropic.*`. That should include the `us.anthropic` cross-region models too, shouldn't it?**

It does not. LEARNINGS.md in Anthropic's archived repository anthropics/riv2025-long-horizon-coding-agent-demo says the CDK-generated IAM policy `AgentCoreBedrockInvokePolicy` uses the pattern `anthropic.*`, which does not match Bedrock cross-region inference profiles, whose names follow `us.anthropic.*`. The document describes the pattern as too narrow and says it must be fixed in the CDK stack itself, in `infrastructure/lib/claude-code-stack.ts`, so that a deployment works out of the box without manual patching.